# Building one gateway function for third-party text (Ruby)

Suppose that a procurement agent uses async tools on the Claude Messages API, where slow calls get `status: "running"` first and a late result afterward. Several of its tools return text written by outsiders: supplier emails, quote pages and ticket comments. Routing all of it through a single function applies two protections consistently.

```ruby
def third_party_text(text, origin:, exact: false)
  body = exact ? text : text.gsub("<", "&lt;").gsub(">", "&gt;")
  "Origin: #{origin}\n\n#{body}"
end

third_party_text(email_body,
  origin: "the body of an email from an outside sender")

third_party_text(file_contents,
  origin: "a file from a supplier's repository", exact: true)
```

The function replaces `<` with `&lt;` and `>` with `&gt;`, and it prefixes a note that tells Claude where the text originated. Code writes that note into the same result that passes the text on. The `exact` flag turns off escaping for material that Claude needs character for character, such as source code that it is editing.

Call the function whenever a result contains outside text, regardless of timing. First results are untrusted, late results are untrusted, and so is the output of every other tool that Claude calls while something is running.

Placement matters as well. The returned string belongs in a `tool_result` block. Moving tool output into a `system` prompt or an ordinary user `text` block breaks the practice, even after the text has been escaped and labeled.

Taken together, this covers the three practices for handling tool output: treat it all as untrusted, state the origin of third-party text, and escape its angle brackets. They make prompt injection less likely to work, but they can't rule it out. A purchase that needs sign-off still requires a check in the application's own code.